A contractor inherits a half-finished migration of a clinic-scheduling site, along with the Claude Code conversation that the client's engineer started. Continuing it with the contractor's own credentials returns a 403 error, and the contractor tries one model after another without luck.

The model isn't the issue. In Claude Code and the Claude Agent SDK, continuing a conversation that came from another organization can cause a 403 error on any model. The way to continue is a credential from the organization where the conversation originated, in this case the client's.

Unset any key or token from another organization first, since it can override your other credentials. Then use the originating organization's sign-in, Workload Identity Federation settings, or a Developer API key. If you have no access to that organization, the remaining option is to start a new conversation.